A treasury analyst is building a spreadsheet of wallet owners from scratch and wonders what to call the columns, and whether his extra notes columns must be deleted before uploading to TRES Finance.

The `tres-import-contacts` skill in the TRES Finance plugin for Claude Code expects three headers:

| Contact Name | Contact Address | Contact Tag |
|---|---|---|
| Binance Hot Wallet | 0xABC... | Exchange |
| Vendor X | 0xDEF... | Vendor |

Contact Name is the label to assign and is required for import; rows without one are skipped. Contact Address, the blockchain address, is also required. Contact Tag is optional, and several tags can share a cell when separated by commas, as in `Exchange, Custodian`. Because the skill matches headers by name, ignoring case, the columns can be in any order. Additional columns are ignored, including the "Address details" enrichment columns that the export skill adds, so his notes can stay.